`POST https://api.anthropic.com/v1/deployments` creates a scheduled deployment in Claude Managed Agents (beta). The request sends four headers (`x-api-key`, `anthropic-version`, `anthropic-beta` and `content-type`) and a JSON body with fields such as `name`, `agent`, `environment_id`, `async_tools`, `initial_events` and `schedule`.

```bash
curl -fsSL https://api.anthropic.com/v1/deployments \
  -H "x-api-key: $ANTHROPIC_API_KEY" \
  -H "anthropic-version: 2026-10-21" \
  -H "anthropic-beta: managed-agents-2026-04-01" \
  -H "content-type: application/json" \
  -d @- <<EOF
{
  "name": "Weekly compliance scan",
  "agent": "$AGENT_ID",
  "environment_id": "$ENVIRONMENT_ID",
  "async_tools": {"type": "enabled"},
  "initial_events": [
    {"type": "user.message", "content": [{"type": "text", "text": "Run the weekly compliance scan."}]}
  ],
  "schedule": {
    "type": "cron",
    "expression": "0 20 * * 5",
    "timezone": "America/New_York"
  }
}
EOF
```